The permission-error result for the Claude API's text editor tool (`str_replace_based_edit_tool`) applies whenever access rights get in the way of creating, reading or modifying files. Your application describes the problem in the `content` of a `tool_result` and sets `"is_error": true`. For a blocked write, the message might read:

```json
{
  "role": "user",
  "content": [
    {
      "type": "tool_result",
      "tool_use_id": "toolu_01A09q90qw90lq917835lq9",
      "content": "Error: Permission denied. Cannot write to file.",
      "is_error": true
    }
  ]
}
```